**Am I right that Zoom Team Chat uses one endpoint for both adding and removing a bookmark? And how are scheduled messages handled?**

Yes. In the Zoom Team Chat API, PATCH `/chat/messages/bookmarks` adds or removes a bookmark (`addOrRemoveABookmark`), and GET on that same path lists bookmarks (`fetchBookmarks`).

Scheduled messages have their own pair of operations. GET `/chat/messages/schedule` lists scheduled messages (`listScheduledMessages`), and DELETE `/chat/messages/schedule/{draftId}` deletes one (`deleteScheduleMessage`). The path parameter for that deletion is named `draftId`, not `messageId`. The Zoom plugin's `team-chat.md` reference in anthropics/knowledge-work-plugins places all four operations under the Chat Messages tag, with base URL `https://api.zoom.us/v2`.